A data operations specialist is asked which outside feeds the research team needs before the visuals for a stock report are produced. She wants to avoid chasing data that nobody requires.

Task 4 (Chart Generation) of the initiating-coverage skill in Anthropic's anthropics/financial-services repository uses two kinds of external market data. The first is historical stock price data, which feeds chart 01, Stock Price Performance; the skill names Yahoo Finance and Bloomberg for it. The second is historical valuation multiples, which feed chart 34, Historical Valuation Multiples, and this data is marked optional.

The pre-start checklist asks whether each kind can be accessed. If external data is missing, the instruction is to gather it from Yahoo Finance, Bloomberg or similar sources. Her priority is therefore the price history.